**How Claude Enterprise Decides Which Features a Member Gets**

Role-based permissions on Claude's Enterprise plan work in layers, and a member's access can be predicted by reading them from the top.

The first layer is the organization-level toggle for a feature. It acts as a main switch: when it is off, nobody can use the feature, whatever their role. An organization that wants Cowork for only one team must therefore still turn Cowork on at the organization level and use custom roles to decide who receives it.

The second layer is the role selected for the member. User, Admin and Owner are built-in roles, and members who hold them take their permissions directly from those roles. Only members whose role is set to "Custom" are governed by the group-and-role system. Both kinds of member can exist side by side, which lets an organization migrate gradually. Owners and Primary Owners are never restricted by custom role permissions and always have full access to all features.

The third layer applies to "Custom" members alone. A custom role is a set of permissions, groups are assigned to custom roles, and members receive permissions through the groups they belong to. A "Custom" member in no group has no custom role permissions at all, so every feature that requires a permission is greyed out or hidden. Each such member needs at least one group that is assigned to a custom role.

When a member belongs to several groups, the permissions add together. One role granting a feature is enough, and a second role cannot take that grant away. If Engineering's role grants Claude Code and Marketing's role does not, a person in both groups has Claude Code.